Devon leads growth at a meal-kit company. His week includes drafting a new refer-a-friend offer, deciding what people earn, checking whether partner sales are counted, and working out why some referrals never appear. He wants to know how much of this he could do through Claude.

The GrowSurf plugin's listing in the Claude marketplace covers each of those jobs. By the listing's description, Claude can be used with the plugin to set up a draft referral or affiliate program, configure rewards and manage participants. It can also track referrals and affiliate sales, read analytics, and troubleshoot referral tracking. Devon's missing referrals fall under troubleshooting, and his partner-sales question falls under tracking. These capabilities are what the listing states; Anthropic notes that it cannot verify that a developer's plugin tools will work as intended.